Suppose a script copies members from another system into a Claude Console organization, and it has been sending removals or role changes for admins that were always rejected. Those same calls can go through starting January 7, 2027, so the script's output for admins needs a review. The cause is a new capability of the Admin API, which is now able to manage admins in most Claude Console organizations.